A front-end engineer joining a project that embeds Zoom meetings is trying to work out where the meeting object gets created and how results come back from each call. With Client View in the Zoom Meeting SDK for Web, he works with one shared object: everything goes through `ZoomMtg`, a global singleton. The Client View skill in the partner-built Zoom plugin from anthropics/knowledge-work-plugins describes the API style as callback-based, so he passes `success` and `error` functions in the options:

```javascript
ZoomMtg.init({
  leaveUrl: '/meeting-ended',
  success: () => console.log('SDK initialized'),
  error: (err) => console.error('Init failed:', err)
});
```

`ZoomMtg.join()` follows the same pattern with its own `success` and `error` callbacks. For meeting events, the Zoom plugin's overview table names `inMeetingServiceListener()` as the mechanism in Client View.